`client_assertion()` is the Python helper that supplies the client assertion, the JWT that authenticates your app to auth.claude.com, for a Linked billing token refresh (Claude Platform OAuth, beta). Call it for every refresh, so that the JWT is read from its file again and not taken from a cached copy. The refresh request has no `scope` parameter.

```python
def client_assertion() -> str:
    return Path(os.environ["CLIENT_ASSERTION_FILE"]).read_text().strip()

request = {
    "grant_type": "refresh_token",
    "refresh_token": tokens.refresh_token,
    "client_id": CLIENT_ID,
    "client_assertion_type": JWT_BEARER,
    "client_assertion": client_assertion(),
}
```

`JWT_BEARER` is `"urn:ietf:params:oauth:client-assertion-type:jwt-bearer"`, and `CLIENT_ID` is your app's client ID.